An account-provisioning service at a software reseller changes people's roles in Claude Enterprise and sends invites without trouble, until a ticket asks for a batch of staff to be moved to the `managed` role. The service's Enterprise Admin API key holds `write:members`, the scope that changes member roles, removes members, and creates and withdraws invites.

For this one role, `write:members` alone falls short. Assigning `managed` needs `write:rbac_groups` on the same key, whether the role is set through a role change for an existing member or on an invite for a new one. The primary owner has to select both:

```text
write:members
write:rbac_groups
```

`write:rbac_groups` also lets the key create, rename and delete groups. Neither scope covers read endpoints, so a service that looks members up before changing them needs `read:members` as well.